Phishing pages, lookalike domains and voice clones now take attackers minutes to create with AI, and a campaign can run over email, SMS, phone and social media simultaneously, according to Anthropic's case study on Doppel. At that pace, having a person investigate each miss and patch detection weeks afterward falls behind. That assessment comes from Doppel's Co-founder and CTO, Rahul Madduluri, who put the requirement this way: "Our systems need to evolve at the rate attackers do."